Hosted on Azure and Hosted on Anthropic differ in model coverage and in the workloads they suit within Claude in Microsoft Foundry. Hosted on Azure carries the recommendation for most workloads, with the limit that only some Opus, Sonnet, and Haiku models are offered there. Hosted on Anthropic covers every Claude model available on Microsoft Foundry. It is recommended when a workload depends on a model hosted only on Anthropic or on a feature available only with Anthropic hosting.